"Can I just flip it on myself?" asks the Primary Owner of a cycling-apparel brand's claude.ai organization. Designers want Claude to look up fabric specs held on a server that is reachable only inside the office network.

The fitting feature is the MCP tunnel in Claude Enterprise, which makes a private Model Context Protocol (MCP) server available as a custom connector. The answer to her question is no. Anthropic turns tunnels on for each organization separately, and nobody in the organization can enable them in claude.ai, whatever their role.

The organization must be on the Enterprise plan, and some compliance configurations rule tunnels out. The one way to get access is a request to the Anthropic account team. She copies the organization ID from **Organization settings > Organization and access** (`https://claude.ai/admin-settings/organization`) and includes it in that request.